# Design note: handling results from the Claude API's Delete chat endpoint

This note covers how a client should identify chats and interpret outcomes when it calls the compliance endpoint `DELETE /v1/compliance/apps/chats/{claude_chat_id}`.

**One name for the identifier.** The request takes the chat's tagged ID, a string like `claude_chat_abc123`, in the path parameter `claude_chat_id`. The response returns a field with the same name. A client can use `claude_chat_id` on both sides and compare the two values.

**Ignore the deprecated duplicate.** A 200 response contains the ID twice:

```json
{
  "claude_chat_id": "claude_chat_abc123",
  "id": "claude_chat_abc123",
  "type": "claude_chat_deleted"
}
```

The `id` field is deprecated in favor of `claude_chat_id`. Both always hold an identical value, so reading `id` adds no information. New code should parse `claude_chat_id` only, and existing code that reads `id` should move over.

**Mark a chat as deleted only after success.** The call permanently deletes the chat plus all of its associated messages and files, with no undo. A client's own records should change to "deleted" when the 200 arrives, and any confirmation step belongs before the request, since nothing can be restored afterward.

**Keep a retry path.** If the response is a 503 whose error code is `chat_delete_remote_sessions_unconfirmed`, the endpoint could not confirm deletion of the chat's remote sessions, which it removes first. The chat has not changed in that case, so the client keeps it listed as existing and can issue the request again.